Upgrading to Claude Opus 4.5, with significantly improved intelligence at a third of the cost, was Anthropic's recommendation for users of a model retired on January 5, 2026. All requests to the retired model began returning errors, and researchers who wanted continued API access could apply through the External Researcher Access Program. The model was Claude Opus 3, identified as `claude-3-opus-20240229`.